A graduate student, Wen, leaves Claude Code running in auto mode while it reorganizes simulation scripts. Scrolling back, Wen finds a faint row labeled "Not run" where a tool call should have been and can't tell whether something crashed.

The row does not report a tool failing during execution. In auto mode a check decides on tool calls, and sometimes that check has no usable answer, so the call isn't run. Claude Code 2.1.296 (October 9, 2026) improved how this case is displayed: it shows as a dim "Not run" row instead of the red error that earlier versions used.

Wen should read the row literally. That tool call never ran, so whatever it was meant to do did not happen through it. Someone on a version before 2.1.296 would have seen the same event as a red error.